A DevOps engineer set up a hook in Claude Code that adjusts shell commands just before they run. In auto mode, she now sees `a hook changed this call's input after auto mode reviewed it` and worries that her deployment command was flagged as dangerous.

The denial isn't a finding that the action is unsafe. The server reviewed the call, and then a hook or mod altered the call's input, so the review no longer covers what would actually run.

The effect can spread to later calls in the same Claude response, which may be denied with this reason:

```text
another call in this response was changed after auto mode reviewed it, or could not be confirmed unchanged
```

Claude can issue each denied call again so that the server reviews it.